A used-car marketplace writes listing descriptions in bulk with a Message Batch, a group of requests that the Claude API processes together. One description came out wrong, and the developer wonders whether the team's traces hold anything about that single request. Until now she has logged prompts in her own code.

The December 10, 2026 release notes said that the API emits `anthropic.messages.create` spans for the requests in a Message Batch when it processes them. A span is a trace record, which API tracing exports to an OpenTelemetry destination. With the destination set to Full content, these spans include the requests' prompts and replies, so the faulty listing's prompt and Claude's reply can be read there.

Volume deserves planning, since a large batch can send many spans. Sending a batch's create request with a `traceparent` header whose sampled flag is off turns its spans off.